A 400 on a connector usage request that is grouped with `group_by[]`, or filtered on `product`, `rbac_group_id` or `user_id`, can come from its sort parameters. Two combinations trigger it: passing the direction `order` with no `order_by`, and explicitly passing `order_by=connector_name`. The rule applies to the Claude API's beta Get Connector Usage endpoint, used by Claude Enterprise organizations with a `read:analytics` key. The call below is rejected because `order` stands alone beside a `product` filter:

```
GET /v1/organizations/analytics/connectors?date=2026-03-02&filter[]=product:chat&order=desc
```